**Channels that Remove Slack Channel rejects**

Remove Slack Channel, the beta Claude API endpoint `DELETE /v1/organizations/claude_tag/slack_channels/{id}`, cannot remove every conversation from Claude Tag. It returns HTTP 400 when the identifier belongs to a group direct message. It also returns 400 when the channel holds configuration that this API does not manage. These two cases are in addition to the 400 sent while `enabled` resolves to `true` for the channel.